A developer who wrote a back-end script against Claude's Messages API is now building a moving-day inventory app for iPhone. He scrolls through the Swift package's symbols looking for a way to assemble a raw Messages request, and finds none.

That absence is by design. Claude for Foundation Models, in beta for the OS 27 betas, is not a general-purpose Messages API client. What it exposes is the provider conformance for Apple's Foundation Models framework, plus the types that configure that provider and report on it. Examples are `ClaudeLanguageModel`, `ClaudeModel`, `AuthMode`, `ClaudeServerTool` and `ClaudeServerToolActivity`.

Inside the iPhone app, he talks to Claude by giving a `ClaudeLanguageModel` to Apple's `LanguageModelSession` and calling methods such as `respond(to:)`. For work that needs the Messages API directly in another language, like his script, Anthropic's Client SDKs are the tool.